`getting-started` is the instructional component of the Facebook Ads by Markifact plugin in the Claude marketplace. It teaches how to use the Markifact plugin to discover and run marketing operations, to select connections and accounts, and to work with files. Its stated use is onboarding or guidance on the plugin's workflow.